**When the forward proxy has to block metadata addresses**

A forward proxy that receives hostnames from the gateway becomes responsible for refusing destinations such as cloud-metadata and link-local addresses. Two Claude apps gateway setups hand it this job. Under proxy-only egress, the SSRF (server-side request forgery) address check is carried out by the proxy's allowlist. When the gateway is set up to connect to the identity provider by hostname, the check shifts to the proxy for the identity provider requests that pass through it.